A solo developer runs a podcast show-notes generator on an earlier Claude model and has been searching the repository by hand for anything that a model upgrade might disturb. Claude can do this work through the `/claude-api` command, which helps with building on Claude Opus 5.6.

To get a list of problems without any edits:

```text
/claude-api list what breaks moving to claude-opus-5-6. Don’t edit code.
```

To migrate the existing project:

```text
/claude-api migrate this project to claude-opus-5-6
```

The generator's prompts may also need attention for the new model, and this version limits fixes to behavior the developer confirms:

```text
/claude-api update this project’s prompts for claude-opus-5-6. Only fix behavior that I confirm.
```

If a fresh start is preferable, the same command builds something new:

```text
/claude-api build a small app that uses claude-opus-5-6
```